The `/pia-generation` skill in Anthropic's privacy-legal plugin (claude-for-legal repository) builds its default template from answers given in Part 3 of the cold-start interview. That part asks what triggers a privacy impact assessment (PIA) at the company, whether every new feature or only certain categories; how long a good PIA is, "two pages or twenty"; and who signs off, the user alone or a review committee. The trigger, format, depth and sign-off then shape every PIA the skill drafts.